**After upgrading a classic project, my filter on its old ID still works, so I'm covered, yes?**

Only partly. Upgrading a classic project, the kind that bundles chats, doesn't replace its ID. The upgrade creates a project with its own `chan_` ID, and the classic project keeps its `claude_proj_` ID. Reports from the Claude usage and cost analytics API (beta, header `analytics-usage-cost-2026-08-24`) can therefore list the project under both.

A filter with only the old ID leaves out whatever is listed under the new one. Add an entry for each ID:

```
claude_project_ids[]=claude_proj_...&claude_project_ids[]=chan_...
```

With an SDK, pass both IDs in `claude_project_ids` (Go: `ClaudeProjectIDs`; Java: `claudeProjectIds`). With cURL, use the `-g` option so that the brackets are sent as written.